The Slack data analyst bot in the Claude Cookbook (published April 8, 2026, written in Python) handles a mention in three stages. First it uploads the attached CSV and starts a Claude Managed Agents session. Next it streams the agent's progress back to the Slack thread. Finally it posts the finished report to that thread. A follow-up message in the same thread continues the existing session, so the conversation can run over multiple turns.